**Our Claude agent calls tools and fails on the follow-up request with a 400 about `redacted_thinking` blocks. Where do I start looking?**

Start with the position at the front of the error message, such as `messages.1.content.0`, which identifies the offending block. This 400 `invalid_request_error` contains:

```text
`thinking` or `redacted_thinking` blocks in the latest assistant message cannot be modified.
```

A request can get it when its thinking blocks don't match what the Claude API returned. With tool use, pass back every `thinking` and `redacted_thinking` block from the assistant turn exactly as you received it. Blocks whose `thinking` field is empty have to go back too. Then check any code that filters content blocks by type before resending, and make sure that it keeps both `thinking` and `redacted_thinking`.